All tests pass for a pottery studio's kiln-schedule bot, because the mock replies contain a single action each. Against the real API, the bot takes the first requested action, answers it, and receives an `invalid_request_error`.

The mocks hid a feature of the computer use tool (`computer_toolset_20260801`) on the Claude API. A model such as `claude-opus-5-6` often sends several `tool_use` blocks in one turn, known as a batch action: click the temperature field, type a value, take a screenshot. A request that leaves any block of that batch without a `tool_result` is rejected, so a loop reading only the first block fails on its next call.

The repair is to iterate over every `tool_use` block in order and put one result for each, matched by `tool_use_id`, into the next `user` message. Blocks skipped after a failure need results too. The mocks should include a three-block reply.